# What decides the rows in a Claude Enterprise project report

Three choices shape a Usage and Cost Analytics API report on claude.ai projects: what to group by, how finely to slice time, and whether to measure money or tokens. Grouping by project and grouping by project tag are both in beta, and only Claude Enterprise organizations with access to project tags can use them. A project tag is a label on a claude.ai project, made of a key such as `cost_code` and a value such as `CC-4410`.

**Grouping.** A cost request that lists both `claude_project_id` and `tags.claude_project[cost_code]` in `group_by` returns one row for each combination of project and value that has usage or cost. Dropping `claude_project_id` leaves one total for each tag value. Dropping the tag entry instead leaves one total for each project. With neither, the response is a single row for the whole range.

**Time.** To get separate rows for each day, set `time_bucket_width` to `1d`:

```python
client = anthropic.Anthropic()

rows = client.beta.organization.analytics.cost.list(
    starting_at="2026-11-01T00:00:00Z",
    ending_at="2026-12-01T00:00:00Z",
    group_by=["tags.claude_project[cost_code]"],
    time_bucket_width="1d",
    limit=1000,
)
```

This Python SDK call gives daily cost for each `cost_code` value in November 2026. Buckets shorter than a day, and other dimensions, are governed by separate limits on grouping by project or project tag.

**Measure.** The API's usage endpoint accepts the same parameters as the cost request and reports tokens. Each of its rows carries `usage` where a cost row carries `cost`.

A report by project alone, a report by tag alone, a daily report and a token report can each span up to 31 days.